**Q: Claude API, `claude-haiku-5-5`, computer use. A coworker on Bedrock told me to use `computer_20251124`. Same for me?**

Your coworker's version is the one for Amazon Bedrock. At the October 7, 2026 launch of Claude Haiku 5.5, the computer use version depended on the platform. On the Claude API, and on Google Cloud, the one to use was the `computer_toolset_20260801` toolset. On Amazon Bedrock it was `computer_20251124`.

If you are porting code from Claude Haiku 4.5, look for `computer_20250124` too. That version returns a 400 error on Claude Haiku 5.5, so replace it with the one that matches your platform.